"If Claude's script runs on Anthropic's machines, how does it reach the catalogue lookup that runs on ours?" A developer at a regional library network asks this while planning a feature that checks a reading list against every branch's holdings.

Programmatic tool calling (PTC) on the Claude API handles that handoff. With PTC, Claude writes a script that calls tools as functions, and the script runs in the code execution container hosted by Anthropic. When the script reaches a tool call, the container pauses. The call is then executed, either client-side (by the developer's application, as with the catalogue lookup) or server-side (on Anthropic infrastructure). The result returns to the running code, which carries on from there.

That result does not enter Claude's context. The branch-by-branch holdings stay inside the script, and Claude sees only the script's final output.